Two independent certifications are what a complete written proof or refutation of the goal needs, and a round has to contain however many checks, called verify queries, are still missing. The requirement also covers a goal that the judge has raised away from, though not the refutation of a goal it raised to. Both checks go against one chain, the most complete one when several result files offer full proofs, and a third check is justified only by covering something new. This is the audit rule, in force every round of `/math-proof:siege` in Anthropic's math-proof plugin.